Claude Haiku 5.5 holds the position of current Haiku model on Claude Platform, and Claude Haiku 4.5 is the legacy model that came before it. The older model can still be called, yet Anthropic advises developers who use it to consider migrating to Claude Haiku 5.5. A dedicated guide, titled "Migrate to Claude Haiku 5.5", explains what changes when moving from Claude Haiku 4.5 to its successor.